After retiring an old on-premises box, a 3D-printing bureau noticed the machine was still claiming agent jobs. Its AWS IAM role had been "frozen" by denying `aws-external-anthropic:Create*`, `Update*`, `Delete*` and `Archive*`.

None of those wildcards matches `ProcessEnvironmentWork`, the action that a self-hosted sandbox worker uses on Claude Platform on AWS to handle an environment's work items. It authorizes five routes:

```text
GET  /v1/environments/{id}/work/poll
POST /v1/environments/{id}/work/{work_id}
POST /v1/environments/{id}/work/{work_id}/ack
POST /v1/environments/{id}/work/{work_id}/heartbeat
POST /v1/environments/{id}/work/{work_id}/stop
```

In order, these poll for work, post results, acknowledge an item, send a heartbeat and stop an item. The old machine kept all five abilities under the wildcard denies. Naming `aws-external-anthropic:ProcessEnvironmentWork` in the deny statement cuts it off.